An engineering firm's inclusion lead has been asked whether the company is fair, and she knows a single overall percentage won't answer it. She wants to see who gets hired, who moves up, and how pay compares.

The people-report skill in Anthropic's human-resources plugin, from the knowledge-work-plugins repository, lists four diversity metrics that cover those stages. The first is representation by level, team, and function. The second is pipeline diversity, meaning the hiring funnel broken down by demographic. The third is promotion rates by group, and the fourth is pay equity analysis. She runs `/people-report diversity` and uploads a CSV or describes her data. The skill names demographics as a helpful field for diversity reports, if available, and compensation as helpful where it is relevant, as it is to her question about pay.